Several encryption keys already live in the AWS account of a solar-panel installer, and its engineer wonders whether connecting storage for a Claude-based quoting assistant opens any of them to the new roles.

The KMS grants are narrow. In the Terraform file for a customer-held Amazon S3 bucket with Enterprise Frontier Safeguards (EFS), the `ingest`, `read` and `maintenance` roles name only the key that the file itself creates. A `kms:ViaService` condition makes each grant work only through S3. The `read` role's statement shows the pattern:

```hcl
{
  Sid       = "DecryptThroughS3"
  Effect    = "Allow"
  Action    = ["kms:Decrypt"]
  Resource  = aws_kms_key.retention.arn
  Condition = { StringEquals = { "kms:ViaService" = local.s3_via_service } }
},
```

`read` gets `kms:Decrypt` alone. `ingest` and `maintenance`, which both write objects, get `kms:GenerateDataKey` and `kms:Decrypt`. `local.s3_via_service` is built from the bucket's region as `s3.${local.region}.${local.url_suffix}`.